**Trusting a teammate's definition folder by editing a file**

Claude Code may report `Its agent definition was not restored` after resuming a stopped agent team teammate whose definition file sits in an untrusted folder. If you'd rather not launch `claude` in that folder to accept the trust dialog, you can record the trust by hand. The debug log prints a key of the form `projects["<path>"]`. Copy it exactly, and under that key in `~/.claude.json` give `hasTrustDialogAccepted` the value `true`. Claude is instructed to leave trust settings alone, so make this change yourself.